**Q: A client emails asking to meet. Which skill in Anthropic's Small Business plugin takes that, and will it put the meeting on my calendar?**

Scheduling stays with inbox-manager, the plugin's email triage skill, and is not handed to any other skill. That covers meeting requests, calendar back-and-forth, and agendas for something already booked. The skill drafts the scheduling reply itself, following its `reply_drafting.md` reference, and names any calendar conflict it finds. It won't put the meeting on your calendar: the skill tells Claude never to book, accept, or decline anything, and to say that the reply is drafted and waiting. The scheduling thread stays in the owner's hands.